Four students sharing 12 minutes in front of professors and fellow students can write a Claude.ai prompt that states those constraints and then lists what they need. The analysis they ask for covers the 3-4 findings most likely to resonate, a flow running from problem through insights to implications, and slides that make complex data simpler while keeping it accurate. For output, they request a slide deck outline to refine in Canva and a separate document of speaker notes. This scenario is the sample prompt in Claude Academy's research-to-presentation use case, "Turn research into presentations."